A response validator ported from OpenAI to the Claude API should not demand a value in every chat completion field. Through Anthropic's OpenAI SDK compatibility layer, seven fields never have content. Token breakdowns are blank, which covers `usage.prompt_tokens_details` and `usage.completion_tokens_details`. Refusal text and audio are blank, which covers `choices[].message.refusal` and `choices[].message.audio`. Log probabilities, the service tier and the fingerprint are blank as well, under the names `logprobs`, `service_tier` and `system_fingerprint`.